**Who's allowed to flip Member analytics? Does it have to be the Primary Owner?**

It doesn't. In a Claude Enterprise organization on usage-based billing, three kinds of people can switch the Member analytics toggle on or off: Owners, Primary Owners, and anyone in a custom role whose Billing permission is set to "Can manage". The toggle controls whether members see the hourly view and usage breakdowns in Settings > Usage, and whoever changes it changes it for the whole organization. To delegate this to someone who isn't an Owner, give them a custom role with Billing set to "Can manage". Team plan and seat-based Enterprise organizations don't have the toggle.